**Q: Isn't Claude just a pretrained language model? I thought pretraining alone is what makes a model answer questions well.**

Pretraining alone is not enough for that, according to an evaluation answer in the Claude Cookbook "Retrieval augmented generation" guide (July 2, 2024). Pretrained large language models (LLMs) are first trained on unlabeled text data, and these base models are not inherently good at following instructions or answering questions.

Claude differs from a basic pretrained model because it has undergone additional training and fine-tuning, including RLHF (reinforcement learning from human feedback). That further training makes Claude more capable at various tasks. The reference answer and the RAG pipeline's generated answer both drew this contrast between base models and Claude.